**Q: I'm picking a model for the toughest job we have, an agent task that stretches over a very long series of steps. Is Claude Sonnet 5.5 the right call if I turn its effort all the way up?**

For the hardest long-horizon work, choose an Opus model. It's the better choice than Claude Sonnet 5.5 for that class of task.

Raising effort, the setting that controls how much Claude Sonnet 5.5 thinks, does have a place: on agentic coding and multistep tool use, `high` suits harder or longer tasks. The top levels, `xhigh` and `max`, make thinking and replies much longer, and they should be reserved for work where you've measured a quality gain. When the work is at the hardest end of the long-horizon range, the recommendation is an Opus model.